A startup's CTO wants to buy Claude through AWS, and her developers insist that Claude Code must be able to look things up on the internet. She has assumed that AWS offers only one route.

There are two, and Claude Platform on AWS fits. With it the company buys Claude through AWS Marketplace but calls the Anthropic API, and developers set `CLAUDE_CODE_USE_ANTHROPIC_AWS`. Unlike Amazon Bedrock, it offers web search, plus the Advisor in Claude Code v2.1.300 or later. The Advisor is deprecated and turns off starting in January 2027.

She should weigh the gaps as well. Claude Code on Claude Platform on AWS lacks the features that require a Claude subscription (Desktop is a partial exception, through Claude Desktop on 3P), plus fast mode, Channels, GitHub Actions, the analytics dashboard, server-managed settings, and the `/design-sync` and `/import` commands. Amazon Bedrock does support GitHub Actions.